**Looking for a workflow's code or a thread's result**

A developer debugging a Claude Managed Agents session (beta) won't be shown what each thread handed back to the program that launched it. The agent's tool calls for starting and managing runs don't appear either, and neither does the program's code. To learn what the program contains, ask the agent that wrote it. These visibility limits apply to dynamic workflows, the feature in which an agent writes a workflow program and the server executes it as a workflow run.